Approval from Anthropic does not by itself change how a company's Claude requests through a software vendor are handled. The vendor has to move those requests first, so the approved company reports its approval to the vendor and checks when the move is complete. There are no terms to accept along the way. What starts at that point is the data retention exemption, under which models requiring data retention (Covered Models) use the vendor's Legacy zero data retention, provided the vendor has it and has finished its own steps with Anthropic.